GitHub repositories mounted into Claude Managed Agents sessions are cached by the platform. A mount is made with a `github_repository` session resource, which clones the repository into the session's sandbox. Because of the cache, later sessions that use the same repository start faster. Claude Managed Agents is a beta feature, used under the header `managed-agents-2026-04-01`.